**Q: I assumed `"ttlMs": 0` from an MCP server meant "never expires". Did I get that wrong?**

Yes, zero means the opposite. `ttlMs` is the cache-lifetime hint, in milliseconds, on the `DiscoverResult` that a server returns for `server/discover` in Model Context Protocol (MCP) version 2026-07-28. With a value of 0, the response SHOULD be regarded as stale straight away, and the client MAY fetch it again each time it needs the result. With a positive value, the client SHOULD treat the result as fresh for that number of milliseconds, counted from when it received the response. A `ttlMs` of 3600000 therefore keeps the result fresh for an hour after it arrives.